**Q: I send Claude a system message saying the session is read-only. Since it comes from the operator, is that enough to stop file writes?**

Not reliably. On Claude API models that accept mid-conversation system messages, Claude does treat a `role: "system"` message as coming from the operator, but that carries no guarantee that the instruction is followed. The message tells Claude what you want and enforces nothing.

A limit like read-only mode should be applied in the code that executes your tools. When Claude requests a write while the session is read-only, your tool-running code is the place that declines to perform it. The system message remains useful for informing Claude that the mode changed, while the actual restriction lives in your application.